Two retired brothers, both former bus drivers, are comparing places to stay in several parts of Europe, and the older one is tired of keeping a dozen browser tabs open. He asks whether the whole hunt could happen in a single chat. The Novasol plugin for Claude offers that. Its Claude marketplace listing says users can search thousands of bookable holiday properties across 18 European countries, all within a conversation. The brothers tell Claude where they want to go, when, how many guests there are, their budget and any must-have features, and matching homes appear in the chat. The properties are described as bookable, but the plugin itself handles the search only and does not perform any booking or payment action.